# How to keep MCP servers working in `claude -p` runs and Agent SDK sessions

Claude Code's non-interactive mode (the `-p` flag) and Agent SDK sessions handle MCP server failures differently from an interactive terminal. Plan for each case below.

1. **Expect Claude to proceed without a dropped remote server.** Claude Code tries up to five times to reconnect. When every attempt fails, Claude goes on without that server's tools until the server reconnects. If the final attempt hit a transient error such as a timeout, retries for an HTTP or SSE server can go on for up to about a day.

2. **Sign in again before retrying, when needed.** If the server requires a new sign-in and appears in `claude mcp list`, log in from your shell:

   ```bash
   claude mcp list
   claude mcp login <name>
   ```

3. **Retry the remote server yourself.** Start the `claude -p` run again, or reconnect the server from your Agent SDK code.

4. **Leave a stdio server alone after a mid-session exit.** Claude Code starts it again the next time Claude calls one of its tools.

5. **Step in when a stdio server never connected.** After a failed first connection, Claude works without the server's tools. For `claude -p`, start the run again, bearing in mind that new runs skip a plugin-provided server for 15 minutes after a failure. For the Agent SDK, reconnect the server from code.

6. **Count on live updates for tools only.** When a connected server sends `list_changed` to announce new tools, prompts, or resources, these two modes refresh just the tool list. An interactive terminal session fetches the updated list without a reconnect.